**Q: I've been reading "Suggestion accept rate" as how often my developers personally click approve on Claude Code's edits. Is that right?**

Only partly. In the Claude Code analytics dashboard for Claude for Teams and Claude for Enterprise plans, "Suggestion accept rate" is the percentage of permission decisions for the Edit, Write and NotebookEdit tools that were approvals. Those approvals include ones made by a permission mode, a rule or a hook. So an edit that a rule or hook allows counts as an approval in the same way as one that a developer accepts by hand, and the rate can't be read as a measure of manual approvals alone. It is one of the dashboard's usage metrics.